**After my time limit fires, is the call really dead?**

*I assumed that once the per-case time limit in my Claude eval runner trips, everything about that case stops, including the API call. Correct?*

Only partly. A per-case wall-clock ceiling, which is a hard limit on a case's total time, does two things when it fires: it reclaims the slot so that another case can run, and it stops further retries for the timed-out case. Aborting the underlying request is beyond its reach, so the call itself may go on running in the background after your runner has moved on.

The ceiling is still needed, because a hung stream can send keepalives indefinitely and defeat an inactivity timer. Record the case as a timeout instead of giving it a zero.